**The express admin setup consent screen**

The consent screen in express admin setup is what a customer's administrator approves after clicking **Connect** in Claude, to enable Enterprise Managed Auth for a connector (Claude Team and Enterprise plans). The connector's developer builds it. It names the workspace, meaning the customer's tenant in the product, and says what approval turns on. It also states that approval replaces any issuers the workspace currently trusts. Only administrators of that workspace may approve.